"I have a file ID, but my agent says there is nothing to analyze," writes a developer building a survey-summary tool for event organizers. The responses were uploaded with the Files API, and the session was created with only an agent and an environment.

In Claude Managed Agents (beta, header `managed-agents-2026-04-01`), an upload reaches the agent's sandbox when it is mounted. Mounting at creation time means listing the file in the `resources` array. In Python:

```python
session = client.beta.sessions.create(
    agent=agent.id,
    environment_id=environment.id,
    resources=[
        {
            "type": "file",
            "file_id": file.id,
            "mount_path": "/data.csv",
        },
    ],
)
```

Here `file` is the object that the upload returned. The entry's `type` is `"file"`, `file_id` says which upload to mount, and the optional `mount_path` chooses its location under the session's uploads directory. C# and Go spell the array `Resources`. On Amazon Bedrock, sessions receive files without the Files API.